**Simplest shell command to see everyone's spend cap?**

*I'm new to the Claude API and just want a quick look, from my terminal, at what each member of our Claude Enterprise organization is allowed to spend. What do I type?*

Call the beta List Effective Spend Limits endpoint with curl:

```bash
curl https://api.anthropic.com/v1/organizations/spend_limits/effective \
    -H 'anthropic-version: 2026-10-21' \
    -H "Authorization: Bearer $ANTHROPIC_API_KEY"
```

The key comes from the `ANTHROPIC_API_KEY` environment variable and travels as a Bearer token in the `Authorization` header. It is a GET request with no body, and no query parameters are required. With `limit` omitted, a page covers up to 20 members by default. The endpoint works for Claude Enterprise organizations only, not for Claude Console organizations.